**Q: I remember Claude Code hanging a full ten minutes on a request nobody answered. Isn't that still how it works?**

That was the behavior before v2.1.242. Those versions waited out the whole `API_TIMEOUT_MS` request timeout, 10 minutes by default, before failing an unanswered streaming request. Later versions apply a first-byte deadline, a separate limit on the wait for response headers, and abort the request when it passes.

A second change came with v2.1.261. Before that version, the retry waited the same deadline as the first attempt, and the `No response from API` message showed no durations. Newer versions report the waits, as in "waited 3m, then 10m on the retry". On Amazon Bedrock the retry still shares the first attempt's deadline, and the message shows one duration.